I assume a spreadsheet that Claude makes in Claude Sheets is just for me, and my coworkers would need an exported copy to work on it. Correct?

No, your coworkers don't need an exported copy. A sheet in Claude Sheets, which became available in beta on November 10, 2026, can be shared. Once you share it, your team can work on it alongside you and Claude, and all three parties edit the spreadsheet together. Export to .xlsx or CSV does exist in Claude Sheets, but Anthropic presents it as an option for when you need all of Excel. For working with your team, sharing the sheet is enough.